A developer running a recipe-rewriting service wants a log of how much text each customer's request consumed. Her current workaround divides character counts by a guessed constant, and she does not trust the result.

The Claude API already reports the exact figures. In the Anthropic Python SDK, the object returned by `client.messages.create()` has a `usage` property that shows the exact token usage of that request, split into input and output tokens:

```python
from anthropic import Anthropic

client = Anthropic()
message = client.messages.create(
    max_tokens=1024,
    messages=[{"role": "user", "content": "Rewrite this soup recipe for two people."}],
    model="claude-opus-5-6",
)
print(message.usage)
```

The printed value looks like `Usage(input_tokens=25, output_tokens=13)`. Since `usage` belongs to the response, she reads it once the call has completed and writes those numbers to her log in place of the estimate.